**403 from MCP tunnel setup. New token, yes or no?**

It depends on the message that comes with the status in the Claude Enterprise tunnel's setup log.

With `Permission denied`, run setup with a new token. This error means that you stored another API key in place of the setup token, or that your plan or compliance configuration rules out tunnels.

With `Tunnel management API is not enabled`, contact your Anthropic account team.

With any other message, a new token doesn't help. Go through each restriction that your organization uses, such as the IP allowlist and Tenant Restrictions. For those two, apply the same fixes as for the `HTTP 403 Forbidden` error, then run setup again.